Directory endpoints in the Compliance API cover organizations, users, roles, and groups. Called with a key that covers the parent organization of a Claude Enterprise tenant, they return data from every linked organization, both claude.ai and Claude Console. Content endpoints are narrower. They cover chats, files, projects, project attachments, and sessions, and they serve Claude Enterprise data only. Among them, the chat, file, and project endpoints return claude.ai chats, files, and projects.